`netsuite-suiteskills-customers-sales` is one of the five skills included in NetSuite SuiteSkills, a plugin in the Claude marketplace. According to the plugin's listing, the skill is used for Customers & Sales work. The items named for it include Advanced Pricing Price Rule Review, Customer Service Order Triage, Customer Support Assistant, Knowledge Base Quality Assistant and Lead Management Assistant.